**`tool_result` blocks for a browser batch**

`tool_result` blocks are how an application answers a batch (a turn with several member calls) from Claude's browser use tool, `browser_toolset_20260801`. Each `tool_use` gets exactly one, all placed together in the next `user` message. Every result carries `toolset_name`, and its content is typically a brief acknowledgment. If the action loaded a new page, the result additionally holds a `browser_state` block reporting the tab's updated URL.

```json
{
  "type": "tool_result",
  "tool_use_id": "toolu_01D7FLrfh4GYq7yT1ULFeyMV",
  "toolset_name": "browser",
  "content": "Clicked element ref_3."
}
```